A procurement lead at a regional health service has been asked to draw up a shortlist of firms that could build and run AI agents for a large organization like hers. She wants one with a long record in data work and experience in her sector. Quantium fits that description. It is an AI and data analytics company headquartered in Australia, with more than 23 years of experience building AI and data solutions for retail, consumer, financial services, government and health organizations. The firm designs, builds and deploys AI agents, and its client portfolio consists of large-scale enterprise clients. Quantium is also a Claude customer, and its Executive, AI Partnerships, Justin Spratt, discussed how enterprises are deploying Claude in a Q&A with Anthropic.